A museum's digital team worries that skipping checks during a busy exhibition launch will leave a hole in its tamper-evident record of Anthropic access. It will not stop the record. Anthropic maintains the Access Transparency transparency log (beta, for eligible customers) for the organization whether or not anyone verifies it. Verification is optional and is the way to check the log for yourself.

The team can also hand the work to someone else. An auditor who receives a sample of events can follow the same steps, given an API key with the Activity Feed scope. Anthropic's open-source verifier has a command for events already in hand, `axt-verify events FILE`. The log is provided for information and is not designed or certified to satisfy any security, privacy, or regulatory requirement.